**`Esc` and `/tasks` for stopping Code Mode code**

`Esc` and `/tasks` stop running code in Code Mode, the experimental Claude Code feature in which Claude writes JavaScript that makes tool calls. `Esc` works while Claude is responding or waiting for the code. `/tasks` handles background code after Claude has finished responding: run it in the session, select the running task, and press `x`. Subagents, shell commands, and MCP calls that the code started may still be running afterward, so check `/tasks` and stop each one by selecting it and pressing `x`.